**JSON Web Key Set** is the format in which a Keycloak administrator imports the key set of a self-hosted Claude Managed Agents deployment, on the **Keys** tab of the deployment's client. The same client has **Signed JWT** selected on its **Credentials** tab and **Client authentication** switched on. **JWT Authorization Grant** is enabled as its flow, and no other flow is.